**Q: A colleague told me the Windows build of the Zoom Video SDK isn't limited to x64 and covers ARM machines too. Was she right?**

She was, going by the video-sdk/windows skill in the partner-built Zoom plugin, which is published in Anthropic's knowledge-work-plugins repository on GitHub. Among the features it lists for the Zoom Video SDK for Windows is "Multi-platform support (x64, x86, ARM64)." That makes three processor architectures: x64, x86 and ARM64. The entry sits in the same list as full video session control, raw audio/video capture, raw media injection, and cloud recording and live streaming. The list itself does not break those other features down by architecture.